**I'm brand new to Apify and its Claude plugin keeps mentioning "Actors". What is an Actor supposed to be?**

According to the Apify plugin's listing in the Claude marketplace, Actors are serverless cloud programs for web scraping, automation and data processing. They are the unit that the plugin is built around: you either run ready-made Actors from Apify or build and publish your own. The word turns up in several of the plugin's skills for that reason. `apify-actor-development` develops, debugs and deploys Actors, `apify-actorization` turns an existing project into one, and `apify-generate-output-schema` produces output schemas for one.